An MCP Server, in the Model Context Protocol (MCP), contains three kinds of things: tools, prompts, and resources. The tools are pre-built functions that Claude can use, each already defined with a schema and an implementation. An MCP Client, which is the developer's own server, connects to the MCP Server, and the MCP Server in turn serves as the interface to an outside service.